**Briefing for Leadership: What Comes Before an Agent Build**

*Based on the playbook of Anthropic's forward deployed engineering (FDE) team, December 2026*

**Strategy precedes prioritization.** Before ranking use cases, a company needs to define its AI strategy and its expected place in the AI ecosystem. The FDE team says that successful agent programs start with a clear ambition and with alignment between company leadership and the transformation office. Ambition shapes which use cases get priority and how close to the frontier they are. Pace shapes the approach, which can be to transform piece by piece, to run transformation in multiple places at once, or even to spin up a mirror of the organization built from the ground up in an AI-native way.

**The first two phases.** Phase 1, Prioritize, settles whether the work is agent-shaped, whether it is worth building, and whether the organization is ready to build it. Phase 2, Discover and design, studies how the work is done today and designs the agent architecture, agent platform and acceptance criteria.

**What "agent-shaped" means.** A good agent-shaped use case draws on the reasoning capabilities of models and also provides the business with real impact. After simpler solutions are ruled out, the "should this be an agent?" checklist tests technical shape (can an agent do this work well?) and commercial shape (should we build it?). The FDE team advises a build when the answer is yes or mostly yes.

**Who must be committed.** The readiness check calls for an executive sponsor who can unblock, a business DRI who holds authority over disputed cases, subject matter experts with dedicated weekly review time, an engineer able to build and deploy the connectors, and teams ready to adopt new ways of working. Without that organizational readiness, the FDE team says, even a strong agent will have little impact.